**Go uses `BetaModelListParams` for beta model listing, so I went looking for that class in C# and Java and found nothing. What am I missing?**

The three Claude SDKs mark the beta params differently under API version `2026-10-21`. Go changes the type name. Its `ModelGetParams` and `ModelListParams` have no `Betas` field, so beta listing uses `anthropic.BetaModelListParams`:

```go
page, err := client.Beta.Models.List(ctx, anthropic.BetaModelListParams{
	Betas: []anthropic.AnthropicBeta{beta},
})
```

C# and Java keep the names `ModelListParams` and `ModelRetrieveParams` and change where they come from. In C#, use the namespace `Anthropic.Models.Beta.Models`:

```csharp
using Anthropic.Models.Beta.Models;

var page = await client.Beta.Models.List(new ModelListParams { Betas = [beta] });
```

In Java, import them from `com.anthropic.models.beta.models` and call `client.beta().models()`. The same-named classes in `Anthropic.Models.Models` and `com.anthropic.models.models` can no longer carry betas.